**Running Claude prompt caching on more than one platform**

Teams that reach Claude through several providers need to know which caching rules travel with the model and which depend on the platform.

**The sharing boundary depends on the platform.** A cache entry is a stored prompt prefix that later requests can read, and it is visible only inside one boundary:

| Platform | Cache is isolated per |
|---|---|
| Claude API | workspace |
| Claude Platform on AWS | workspace |
| Microsoft Foundry | workspace |
| Amazon Bedrock | organization |
| Google Cloud | organization |

Organizations never share entries. Where isolation is per workspace, one prompt sent from two workspaces produces two separate entries, and that alone can depress the hit rate.

**The minimum length travels with the model.** Each model has a smallest prefix that it will cache, and the figure applies on every platform that offers the model:

- *4096 tokens:* Opus 4.6, Opus 4.5, Haiku 4.5.
- *2048 tokens:* Opus 4.7, Mythos Preview, Haiku 3.5.
- *1024 tokens:* Opus 4.8, Claude Sonnet 5, Sonnet 4.6, Sonnet 4.5, Opus 4.1, Opus 4, Sonnet 4.
- *512 tokens:* Claude Opus 5.6, Opus 5.5, Opus 5, Fable 5, Mythos 5, Fable 5.1, Mythos 5.1, Fable 5.2, Mythos 5.2, Sonnet 5.6, Sonnet 5.5, Haiku 5.5. Check the prompt caching docs before relying on their values.

A prefix below the minimum is not cached even when it carries a `cache_control` marker. The request raises no error, and the only sign is `cache_creation_input_tokens: 0`.

**Amazon Bedrock needs a second look.** Although the minimums hold across platforms, Anthropic's docs also direct Bedrock users to AWS's prompt caching documentation for three things: per-model minimums, failure behavior and the names of usage fields. Consult it before porting a monitor that watches `cache_creation_input_tokens`.